Encryption, access controls, and audit logging can safeguard protected health information (PHI) across its whole lifecycle without the data being deleted right away. One of Anthropic's data handling arrangements for the Claude API takes that approach, and its privacy and security safeguards are wider in scope than those of zero data retention (ZDR). Organizations that work with PHI should choose it, and they have no need to obtain ZDR as well. The arrangement is called HIPAA readiness.